Everything looked normal to the CTO of a crop-monitoring startup until the final click. The entry carried no warning, the dialog box opened, and only then came a rejection mentioning a comment she had never seen.

That timing identifies the message. On the Security posture page in claude.ai, "This control's attestation has a comment that this page no longer shows for your organization" appears only after **Attest** is clicked in the dialog box. The attestation, the value saved on a control, shows nothing beforehand. The displayed wording or language can differ from the quotation.

Her first move is to contact the Anthropic account team. She should not click **Attest** again or hand the save to a coworker, because a save that goes through can delete the comment without showing it. She also should not clear the attestation first, since clearing deletes the hidden comment irreversibly.